**`/ide` and the IDE extension (Claude Code 2.1.318)**

The `/ide` command, run from a terminal outside the IDE, is one of two ways to install or update the Claude Code IDE extension as of version 2.1.318:

```
/ide
```

The other way is the editor's own extensions view. Both replace the earlier behavior, because this release stopped Claude Code from installing or updating the extension when it is started in an IDE terminal.